A logistics coordinator has approved the test prompts for her shipment-report skill. Now she wants the wording that summarizes the skill tuned against them, without sitting in front of a silent terminal.

Step 3 of description optimization in Anthropic's skill-creator skill (claude-plugins-official repository on GitHub) has Claude tell her the process will take some time, save the eval set of approved prompts to the workspace, and run the optimization loop in the background:

```bash
python -m scripts.run_loop \
  --eval-set <path-to-trigger-eval.json> \
  --skill-path <path-to-skill> \
  --model <model-id-powering-this-session> \
  --max-iterations 5 \
  --verbose
```

The script handles the full loop automatically. While it runs, skill-creator tells Claude to tail the output periodically and update the user on which iteration it is on and what the scores look like, so the coordinator hears about progress along the way.